**Case study: a long-form writing tool and three interrupted drafts**

A technical publisher streams long chapters from the Claude Messages API. Its tool uses server-side fallback, the beta in which the API hands a refused request to another model. It also has Resumable Messages turned on, under which a request can resume after `max_tokens` or the server timeout. Three drafts show how the pieces combine.

*Draft one was refused partway.* The requested model had streamed part of a passage when the request was declined and a fallback model took over. The editor saw the opening sentences written a second time. With Resumable Messages on, that is the expected behavior: the fallback model starts the interrupted text again from its beginning. The team used the `fallback` block, which marks the handover between models, to show editors where the new model began.

*Draft two stopped at `max_tokens`.* The tool sent a request to resume it, and that request was refused. No other model stepped in. A request that resumes after `max_tokens` gets no server-side fallback, and neither does one that resumes after the server timeout. The team added its own refusal handling to the resume path.

*Draft three came from a follow-up to draft one.* The editor asked for a tighter introduction, so the tool had to send the earlier assistant turn back. The `fallback` block stayed in that turn. Because the first model had written part of the streamed response, the tool could not replay every block it had received. It left out the blocks named in Anthropic's "Send the turn back" guidance.